**Waking the main agent from asynchronous tasks**

Running agents and bash commands asynchronously, with messages that wake up the main agent, is a capability Anthropic lists under Claude Code 2.0.64, together with instant auto-compacting. The tool set changed in that release as well. AgentOutputTool and BashOutputTool were both withdrawn in favor of a single new unified tool, TaskOutputTool.